**Turning off suggested next prompts in VS Code**

Claude Code's VS Code extension began proposing a next prompt, which Tab accepts, in the release of November 13, 2026, version 2.1.325; the suggestions show up in the same situations as in the terminal. Users who prefer not to see them can edit Claude Code's settings.json and set `promptSuggestionEnabled: false`.